# Troubleshooting: a prefilled Messages API request fails or loses its thinking

This entry covers Claude Messages API requests whose last message has the `assistant` role. That final message is a prefill, text that Claude is asked to continue.

**Symptom: a 400 error.** Read the error's `message` first, because it says what caused the failure. Three causes relate to prefills.

1. *The model rejects prefills.* Only Claude 4.5 and earlier models accept them, and all others return a 400 error. Changing the API version doesn't help, since acceptance depends on the model.
2. *The prefill ends with whitespace.* On Claude 4.5 and earlier models, a prefill such as `"The answer is "` is rejected because of its trailing space, while `"The answer is ("` has no such problem.
3. *The request also sets `output_config.format`.* On Claude 4.5 and earlier models, structured outputs and a prefill can't share a request.

**Symptom: every request to the model fails, with or without a prefill.** The model may be retired on the platform in use, and all requests to a retired model fail. Claude Sonnet 4.5 is retired on Anthropic-operated platforms, and Claude Opus 4.5 is deprecated there. Partner-operated platforms set retirement schedules of their own. Swapping in the recommended replacement for either model isn't enough, because those replacements don't accept a prefill. The request has to end with a `user` message instead.

**Symptom: the call succeeds, but no `thinking` block appears.** On Claude 4.5 and earlier models, a request can carry both a prefill and extended thinking (`thinking.type` set to `enabled`) without raising an error. The API treats thinking as off for that request, so the response contains no `thinking` block.